**Keeping the same cursor after a mid-walk 429**

Partway through paging a very large local session, a Claude Enterprise client of the Compliance API messages endpoint may receive a 429 that is unrelated to the organization's rate limits. There is no need to restart the walk or change parameters. The client waits out the seconds given in `retry-after` and resends the identical request, with its `page` value intact if one was used. This case is identified by `error.details.error_code` being `transcript_read_server_busy`.